Federation issuer URLs and JWKS URLs in Anthropic's Workload Identity Federation face network constraints whenever Anthropic fetches them. They must use `https` on port 443, with a public DNS hostname that resolves to public IP addresses, and IP literals are rejected. URLs that Anthropic does not fetch are exempt. When the issuer's JWKS source (how verification keys are obtained) is `explicit_url` or `inline`, `issuer_url` is only compared as a string and may point to an internal hostname.